A consultancy maintains a staging tunnel for a client's help desk tools and reinstalls it often. Each reinstall starts with a fresh one-day token, and the old ones are left to lapse. The lead developer assumes lapsed tokens take up no room.

They do. An MCP tunnel in Claude Enterprise has a maximum of 20 connect tokens and a maximum of 20 setup tokens. Connect tokens let a tunnel client connect and receive requests, while setup tokens let the tunnel stack's setup component manage the tunnel's certificate authorities. A token of either kind keeps counting until it is revoked, even after its expiry date has passed.

Twenty reinstalls without cleanup would fill the setup token allowance. The remedy is for an Owner (Owner or Primary Owner) to revoke each setup token after setup, and for retired connect tokens to be revoked as well.